**Code review: exit conditions for a Managed Agents event loop**

*A teammate's Python loop for our self-hosted Claude Managed Agents server breaks on every idle event and every error, and ignores termination. What should I flag?*

All three need changes:

- `session.status_terminated` should end the loop.
- `session.status_idle` should end it too, except when `stop_reason.type` is `requires_action`, which means the session has paused for a tool call.
- `session.error` should be reported while the loop keeps reading, because the server can retry a failed model call and finish the turn.

With `stream` opened by the Python SDK's `client.beta.sessions.events.stream(session_id)`, those rules look like this:

```python
for event in stream:
    match event.type:
        case "session.error":
            error_message = event.error.message if event.error else "unknown"
            print(f"\n[Error: {error_message}]")
        case "session.status_idle":
            if event.stop_reason.type != "requires_action":
                break
        case "session.status_terminated":
            break
```